**The narrative version of a theory-of-change diagram in Claude**

Claude can write a narrative version of a theory-of-change diagram that it drew in chat. The diagram shows a program's causal chain from inputs through outcomes to impact as boxes and arrows, and the narrative version turns those boxes and arrows into paragraphs. A user gets it by asking Claude for it. The text serves as a starting draft for the logic model section of a proposal.